**Timeline: setup, resource use and background work in Claude Code 2.1.202 to 2.1.207**

Claude Code is Anthropic's agentic coding tool for the terminal and IDE. These entries follow its maintenance and configuration features in release order.

**2.1.202.** `/config` gained a "Dynamic workflow size" setting, which controls how large Claude generally makes dynamic workflows, with small, medium or large agent counts. It is an advisory guideline and does not enforce a cap. Telemetry from agents spawned by a workflow began to carry the OpenTelemetry attributes `workflow.run_id` and `workflow.name`, so a run's activity can be reconstructed from OTel data.

**2.1.203.** Loading a large bundled dependency lazily instead of inlining it cut binary size by about 7 MB and startup memory by about 7 MB. The "claude command missing or broken" warnings were removed from startup and moved to `/doctor` and `/status`.

**2.1.205.** The auto-updater started streaming binary downloads to disk instead of buffering them in memory, which lowered its peak memory use by roughly 400 MB. `/doctor` became a full setup checkup able to diagnose and fix issues, and `/checkup` is its alias.

**2.1.206.** A new `/doctor` check proposes trimming checked-in `CLAUDE.md` files by cutting content that Claude could derive from the codebase. Background agents began upgrading in the background right after a Claude Code update, replacing the slow stale-session upgrade that had happened on attach. In the agents view, Ctrl+X now permanently removes a completed session.

**2.1.207.** Claude Opus 4.8 became the default model on Bedrock, Vertex and Claude Platform on AWS.